**Auto mode allow rules** are a Claude Tag admin setting written as plain sentences. Each one pre-approves actions that Claude's permission checker would otherwise flag or stop. The rules take effect in the sessions of a scope, meaning a Slack channel, a workspace, or the whole organization, and are managed at `claude.ai/admin-settings/claude-tag`.